Escape room designers use a puzzle-building assistant over long sessions. In one message Claude writes a cipher key to a file, and two messages later it can't find that file. The developer's stopgap is to paste the key into every prompt.

The cause is the default behavior of the Claude API's code execution tool, the sandbox where Claude runs commands and edits files. Each request starts in a new container unless the app passes back the container ID from an earlier response.

That ID is already being returned. Every code execution response has a `container` object at its top level, outside the content blocks, and its `id` can be reused across requests. The app should store the `id` with the design session and pass it back on follow-up requests, so that Claude works in the container holding the cipher file. Omitting it gives a different designer a fresh container.